**Q: `/vendor-review` performance metrics, Anthropic Operations plugin. Which ones?**

Five metrics appear in the evaluation framework of the `/vendor-review` skill, which ships in the Operations plugin of Anthropic's GitHub repository anthropics/knowledge-work-plugins:

1. SLA compliance, where SLA stands for service level agreement
2. Support response times
3. Uptime and reliability
4. Feature delivery cadence
5. Customer satisfaction

These metrics make up the performance part of the review. The skill evaluates a vendor on cost, risk, performance and fit, and current performance data is one of the details it invites the user to supply along with the vendor name and the context of the review.